# How to require approval for every agent toolset call (Python SDK)

This guide configures an agent in Claude Managed Agents (beta) so that each call to the agent toolset, `agent_toolset_20260401`, waits for a person. The mechanism is a permission policy, a setting that controls which tool calls can run.

**Step 1: Pick the policy.** Choose `always_ask`, which holds each call until you approve it. The `auto` policy doesn't meet this requirement, because it lets the server decide and can run a call without approval.

**Step 2: Put the policy in the `tools` configuration.** Policies are set there when you create the agent. A value in `default_config.permission_policy` applies to every tool in the toolset:

```python
agent = client.beta.agents.create(
    name="Coding Assistant",
    model="claude-opus-5-6",
    tools=[
        {
            "type": "agent_toolset_20260401",
            "default_config": {
                "permission_policy": {"type": "always_ask"},
            },
        },
    ],
)
```

**Step 3: Keep `default_config` in the entry.** The field is optional, so the shorter entry `{"type": "agent_toolset_20260401"}` is also valid. That form enables the toolset with the API's default policy, `always_allow`, under which calls run without a check. Amazon Bedrock differs: a toolset sent with no policy gets `auto`, or `always_ask` where `auto` isn't available.

**Step 4: Change the policy later if needed.** Updating the agent changes its permission policies. The update reaches sessions created afterward. A session that is already running keeps the toolset configuration it was created with, so to change that session's policies, update its tools.